**Q: I'm writing an inventory script that fetches our Claude Enterprise plugins one by one. If I create a few extra keys in the same org, does each key get its own rate limit?**

No, because the limit is counted per organization rather than per key. The Get Plugin endpoint, `GET /v1/organizations/plugins/{plugin_id}`, allows 300 requests per minute for the organization the key was created in. When a key has no organization of its own, the limit that applies is the parent organization's.

That allowance isn't reserved for Get Plugin either. All Plugins API `GET` requests and validation requests share the same 300 per minute, so other jobs reading or validating through the Plugins API reduce what your script has left. Pace it with that in mind. The Plugins API is unavailable to Claude Platform (Claude Console) organizations and to organizations with HIPAA readiness enabled.